**Design note: caching skill listings in an MCP host**

*Basis:* SEP-2640, the Model Context Protocol (MCP) Skills Extension proposal, created 2026-04-23. Its status is Final and it records the design as accepted; it does not track subsequent protocol changes.

**Goal.** Our host caches results of `skills/list`, the method through which a server enumerates its Agent Skills (directories holding a `SKILL.md` and any supporting files).

**What we store.** We keep whole entries, for example:

```json
{
  "uri": "skill://acme/billing/refunds/SKILL.md",
  "frontmatter": {
    "name": "refunds",
    "description": "Process customer refund requests per company policy",
    "license": "Apache-2.0"
  },
  "resources": [
    {"uri": "skill://acme/billing/refunds/SKILL.md", "digest": "sha256:b2c3d4e5...", "size": 3871},
    {"uri": "skill://acme/billing/refunds/examples/email.md", "digest": "sha256:c3d4e5f6...", "size": 962}
  ]
}
```

In this entry `resources` covers the `SKILL.md` as well as the supporting email example. Each file record must have a resource `uri`, a SHA-256 `digest` and a `size` in bytes of raw content.

**Freshness.** On protocol versions 2026-07-28 and later, the result includes `ttlMs` and `cacheScope`. SEP-2549 defines these for `tools/list` and `resources/list`, and they mean the same thing here: the first hints at how fresh the listing is, and the second marks its cache scope. We rely on them only for sessions using those versions.

**Integrity stays separate.** Neither attribute is an integrity property. The extension's integrity and verification rules govern skill content whether the cached listing is new or old, so a fresh cache entry never relaxes them.

**Schemes.** The cache makes no assumption that URIs begin with `skill://`. `skills/list` returns a server's skills whichever scheme they use, and enumeration is uniform, so `github://owner/repo/skills/refunds/SKILL.md` is stored and handled like any other entry.